A solo founder running a subscription service is about to ask Claude about a failure. He plans to write "some kind of database error" from memory, and he hasn't thought to mention that he upgraded a library last night.

Two tips from the `/debug` skill apply. The skill belongs to the Engineering plugin in Anthropic's knowledge-work-plugins GitHub repository and runs a structured debugging session.

The first tip is to share error messages exactly: "Don't paraphrase. The exact text matters." He should copy the message itself and place it after `/debug`.

The second tip is to mention what changed, because recent deploys, dependency updates and config changes are top suspects. His library upgrade is a dependency update, so it belongs in the description. The skill's Isolate step checks recent changes and reviews error messages, so both details feed directly into the session.